**Recognizing that Claude wants to change a file**

An application that gave Claude the text editor tool needs to notice when an edit is being requested. The Messages API signals this by stopping the response with `stop_reason: "tool_use"`. Inside `content` sits a block of type `tool_use`, with its own `id` and the name `str_replace_based_edit_tool`. Its `input` names the command, the file, the text to find and the replacement, as in this request from `claude-opus-5-6` to fix a Python loop:

```json
{"command": "str_replace", "path": "primes.py", "old_str": "    for num in range(2, limit + 1)", "new_str": "    for num in range(2, limit + 1):"}
```